# Comparing the Two Single-Partner Skills in EULER for Partner Managers

Partner-relationship managers are the audience for EULER for Partner Managers, a plugin in the Claude marketplace with customer-admin scope. Its skills orchestrate the EULER MCP to produce four things: approvals triage, a whole-portfolio pulse, pre-meeting partner briefings, and a Quarterly Business Review (QBR). The last two both focus on a specific partner, and they come from different skills.

| | `generate-qbr` | `partner-briefing` |
|---|---|---|
| Result | A QBR document | A pre-meeting briefing |
| Subject | A specific partner | A specific partner |
| Occasion | The user mentions a QBR, quarterly review or partner business review | Preparation for a meeting with the partner |
| Time frame | Quarterly, as the name indicates | Key stats from the last 30 days |

The `generate-qbr` skill builds its document using EULER MCP tools. Its description ties it to what the user says, so a request that refers to a "partner business review" calls for it just as the abbreviation QBR does.

By contrast, `partner-briefing` is described in terms of reading time and contents. The marketplace listing presents it as a 30-second read with three parts. One part anticipates the topics that the partner will want to discuss, another gives the points that the manager should bring up, and the third supplies the 30-day stats.